A caller who changes one trace setting on an existing Claude API telemetry destination does not have to resend the others, because any trace field left out of an update keeps the value already stored. When the destination is first created, a trace field left out gets its default instead. Both rules belong to the object that create and update requests use for trace settings in the beta Telemetry Destinations endpoints, which manage an organization's OpenTelemetry destinations. That object is `BetaTelemetryDestinationTracesParams`.